Wind-farm engineers drive a turbine-layout simulator by asking Claude to run it from a shell. The developer sketching the Python handler wants to know how many kinds of request it must handle, and in what order.

The Claude API bash tool (`bash_20250124`) sends two. The `tool_use.input` is either `{"restart": true}` or `{"command": "<string>"}`. The handler looks for `restart` first, resets the session and returns a confirmation string. Otherwise it runs the command and returns stdout and stderr combined.

```python
def handle_bash(tool_input, session):
    if tool_input.get("restart"):
        session.reset()
        return "Shell session was reset."
    stdout, stderr = session.run(tool_input["command"])
    return stdout + stderr
```

`session` is the developer's own object, as the API is stateless and the application maintains the shell. Commands are untrusted model output, so `session.run` executes them in an isolated environment: a container, a VM or a restricted user.